The Level 3+ tier of an Agent Skill on Claude Platform covers the bundled files that load as needed. Three kinds belong to it. Additional Markdown files carry specialized instructions and workflows. Executable scripts are run by Claude using bash. Reference materials include database schemas, API documentation, templates and examples. A Skill is a directory built around `SKILL.md`, and Claude accesses these extra files only when they are referenced.